**Briefing: What Windsor.ai for Finance Can Change**

**Subject.** Windsor.ai for Finance is a Claude plugin for payments, subscription and accounting data. It does more than report, and this briefing sets out the changes it can make.

**Changes by platform.** Reporting spans six platforms, while the changes named in the marketplace listing concern two of them.

- In Stripe, the plugin can create customers and subscriptions.
- In QuickBooks, it can create, import, update, recategorize, void and delete transactions.

**The skill dedicated to changes.** The finance-manage skill is described as making "confirmed changes in Stripe and QuickBooks Online through Windsor.ai". It covers both sets of operations above, from creating a Stripe subscription to voiding or deleting a QuickBooks transaction.

**A skill that both analyzes and creates.** The stripe skill analyzes Stripe payments and subscriptions through Windsor.ai, and it can also create customers and subscriptions. It is used when someone asks about Stripe charges, revenue, refunds, fees, payouts, balance or invoices.

**Developer.** Windsor.ai makes the plugin, and its developer tier in the Claude marketplace is Verified. In the marketplace's words, "Verified plugins come from developers whose identity Anthropic has verified." The listing's categories are Finance, APIs and Finances.